During an incident at a logistics startup, the on-call developer lists the storage volumes on the company's self-hosted Claude Managed Agents server. Dozens appear, and he needs the one holding the route files from a single agent session.

The name of a session's `/workspace` volume follows a fixed pattern that depends on how the server is deployed:

| Deployment | Volume name |
| --- | --- |
| Docker Compose | `<project>-ws-<session-id>` |
| Kubernetes | `workspace-<sandbox-name>` |

On Docker Compose, he combines the project name, `-ws-`, and the session's ID. On Kubernetes, the name is `workspace-` followed by the name of the sandbox, so the sandbox name is the value he needs to find. Having identified the volume, he can mount it read-only and copy the route files with a tool that doesn't follow symbolic links, such as `tar`.